**README excerpt: supported environments for a Claude usage exporter**

This exporter was written against the Usage and Cost API, Anthropic's legacy reporting API. It calls two endpoints:

```text
/v1/organizations/usage_report/messages
/v1/organizations/cost_report
```

What it can collect depends on where your organization runs Claude.

**Claude Console organization: usage and cost.** The legacy API is supported here, and both endpoints are used.

**Claude Models on Google Cloud (Anthropic managed): usage only.** The usage endpoint is the single Usage and Cost API endpoint offered on this platform. Two settings differ from a Console setup. Requests go through the organization-level base URL, and they authenticate with Google Cloud credentials rather than an Admin API key. Check IAM (Google Cloud's role-based access control) before running: `roles/claude.admin` is the only predefined role that permits the call. The exporter skips `cost_report` here because that endpoint isn't available. Get cost figures from the Usage and Cost Analytics API, or read them on the **Cost** page in the Claude Console.

**Claude Platform on AWS: not a target for this exporter.** On that platform, the Usage and Cost Analytics API is the one to use in place of the Usage and Cost API.

**Roadmap.** Anthropic directs new integrations to the Usage and Cost Analytics API, which is in beta and reports usage and cost with more grouping and filtering dimensions. It also documents a migration path for existing integrations like this one. Contributors who want to add report types should target that API and leave the legacy calls unextended.